The no-PHI record, which Anthropic keeps when a company confirms in the Verification Portal that an organization doesn't process protected health information (PHI), can be removed only by Anthropic support. Removal carries risk on Claude Platform: it can end the organization's access to Enterprise Frontier Safeguards (EFS, in beta), and it can make the organization's API requests fail.